**Q: I handle brand protection and I'm not a lawyer or a patent agent. If I label the ip-legal plugin's triage memo "privileged" before forwarding it, that protects it, doesn't it?**

No. For a non-lawyer who is not a registered patent agent, the cease-desist skill in Anthropic's claude-for-legal ip-legal plugin marks the memo on an incoming cease-and-desist letter "CONFIDENTIAL — NOT PRIVILEGED," unless and until a licensed attorney reviews it. The marking warns that forwarding the document as "privileged" before an attorney reviews it "does not make it so and can harm you if the matter becomes contested." It says to treat the memo as confidential, forward it to no one outside the legal review chain, bring it to counsel, and let counsel mark it.